**Counting sessions per group with the Compliance API, and agent-owned remote sessions never get attributed to anyone. Bug in my join?**

Probably you are reading the wrong field for that kind of session. Start from `user_id` on each record from List Compliance Group Members, then choose the session field by type:

- Local session objects: match `user.id`.
- User-owned remote session objects: match `user.id`.
- Agent-owned remote sessions: match `started_by_user.id`.

The third case has a catch. An agent-owned remote session carries a human's ID in `started_by_user.id` only when one is recorded, so your code has to allow for sessions where there is nothing to match. Also, the local session list has no user filter, so do that part of the join yourself using the `user.id` on each session object.